Before any data goes into a PDF form, the research-agent demo's pdf skill has Claude answer one question: does the PDF contain fillable form fields? The answer picks between two sets of instructions in the skill's FORMS.md, titled "Fillable fields" and "Non-fillable fields". To get it, Claude runs the following command, working from the folder where FORMS.md sits in the anthropics/claude-agent-sdk-demos repository:

```
python scripts/check_fillable_fields <file.pdf>
```